Nadia's company has an Enterprise plan, so she assumed every Claude Code session had the same protection against users' plugin code. Then she found a contractor on an API key and a build box using a long-lived token.

The protection is the built-in guard, which loads ahead of users' mods (plugins that run code inside Claude Code). It loads when either condition holds:

- the machine has managed settings or a `managed-mcp.json` file
- the session runs on `/login` credentials for a Team or Enterprise plan

Someone on an API key, Amazon Bedrock, Google Cloud's Agent Platform, or Microsoft Foundry gets the guard only through the first condition. A session on a long-lived `CLAUDE_CODE_OAUTH_TOKEN` doesn't meet the second, even with a Team or Enterprise login stored on the machine. Deploying managed settings or `managed-mcp.json` to both machines covers them.